**Is there a way to install the Python Claude Agent SDK without managing a virtual environment by hand?**

*I always forget to activate my venv. Any shortcut?*

Use uv, a fast Python package manager that handles virtual environments automatically. Install uv first, then initialize a project and add the Claude Agent SDK to it:

```bash
uv init
uv add claude-agent-sdk
```

The first command initializes the project, and the second adds the Python package `claude-agent-sdk`. This differs from the pip route, where you create and activate a virtual environment yourself before installing the package. Whichever installer you choose, the Agent SDK quickstart calls for Python 3.10 or later and an Anthropic account.